# How to Start a Design Patent Triage with `/ip-legal:infringement-triage`

The infringement-triage skill belongs to the ip-legal plugin in Anthropic's claude-for-legal repository. A design patent, whose number carries a `D` prefix, claims an ornamental appearance defined by drawings. Claude cannot see those drawings or the accused product directly, so the skill makes this triage mostly a request for materials and a frame for the analysis.

**1. Supply the materials.** The skill has Claude say, "I can't run the ordinary-observer test without seeing the patent figures and the accused product." Paste or attach all patent figures, including any broken-line disclaimers, photos of the accused product from comparable angles, and any prior art designs you know about.

**2. Review the prior-art flag.** The ordinary-observer test is a comparison made by an observer "familiar with the prior art." As earlier designs crowd the field, the patented design's scope shrinks. Claude is told to note which prior art is known and which is missing.

**3. Check the line style.** Solid lines show claimed features, and broken lines show unclaimed environmental context. The triage flags which of the two the alleged copying falls in.

**4. Read the feature walk-through.** Each feature is flagged as looking ornamental or looking functional, and functional features are unprotected.

**5. Note the two cross-flags.** One raises damages under 35 U.S.C. §289, measured by the infringer's total profits on the "article of manufacture," which the skill does not compute. The other raises trade dress as a parallel track.

**6. Bring in a specialist.** Design patent litigation is a subspecialty, and anything beyond first-pass triage goes to a design patent specialist. The skill suggests starting from the IP litigation outside counsel in your practice profile. It flags issues and does not assess infringement.